# Strings a Plugins API client reads, relays, and tolerates

Responses from the Plugins API, which manages the plugins of a Claude Enterprise organization, contain strings that call for different treatment.

**Open-ended values.** Component types, `reach`, scan fields, a marketplace's `source`, and error codes can all gain new values at any time, as can every other string value in the API. A parser built on a closed enumeration breaks on the first addition. Keep an unfamiliar value as an unknown string and continue.

**Opaque values.** List endpoints return a cursor in `next_page`. The client's only job is to send it back untouched as the `page` parameter of the following request, stopping when `next_page` is `null`. Parsing, editing, or building a cursor is off limits. Row count is not a stopping signal either: List plugins can return a short page, or an empty one, with `next_page` still set.

**Diagnostic values.** Errors use the standard Claude API error shape, and the body's `request_id` is what support needs quoted. When one status has several causes that require different handling, `error.details.error_code` tells them apart, and `error.details.plugin_id` or `error.details.plugin_version_id` appears if the cause involves one.

This Python function branches on a known code and falls back to the HTTP status for anything else:

```python
def classify(status, body):
    details = body["error"].get("details") or {}
    code = details.get("error_code")
    if code == "plugin_name_taken":
        return ("name_taken", details.get("plugin_id"))
    if code == "scan_pending":
        return ("retry_after_scan", None)
    return (f"http_{status}", body["request_id"])
```

The `or {}` matters because many errors carry no `error_code`, and the last line means a newly added code is treated the way its status is.